### Why notifications appear next to the status line

Seeing Claude Code notifications on the very row where a custom status line script prints its text is expected behavior in one of two layouts. In that layout the status bar and the notifications occupy a single shared row. In the other, Claude Code sets aside a dedicated row for notifications. The deciding factor is fullscreen rendering: the dedicated row is used with it, and the shared row is used outside it.